**Where a fork records its region, runtime, account and stack**

All 5 GitHub workflows of a fork use the target region stored in the repository variable `AWS_REGION`. The 12-digit AWS account number goes in `AWS_ACCOUNT_ID`, the Bedrock AgentCore runtime ID goes in `AGENTCORE_AGENT_ID`, and the name of the CDK stack for the generated app goes in `APP_CDK_STACK_NAME`. A deployer sets these as GitHub repository variables, listed separately from the repository secrets, while following the new-fork checklist in LEARNINGS.md of the Long-Horizon Coding Agent demo, the archived Anthropic repository anthropics/riv2025-long-horizon-coding-agent-demo.